What fraction of input spend pays for content that a Claude API request could go without, or could load later? Answering that means looking at reference material, at tool schemas and at media that is larger than it needs to be, then totaling the spend on whatever can be removed or deferred. If that content accounts for a tenth of input spend, a tenth of input spend is the most the cleanup can save. This number is the input-hygiene ceiling.